**Some attachments from our Windows users' Claude Desktop SSH sessions never show up in the host's SFTP log. How are they getting across, and can I route them through SFTP?**

From Claude Desktop 4.23118.0 on, a Windows device can transfer files such as attachments without the host's SFTP service when two things are true: it connects with its OpenSSH client, and the login asks for a one-time code or a PIN.

If the Windows device connects with the app's built-in SSH client instead, those transfers do pass through SFTP. The trade-off is that the built-in client supports less of the user's SSH configuration. Even then the SFTP log stays incomplete, since Claude Code reads and edits files on the host directly.